**The follow-up request in Claude API tool use**

The follow-up request is the call a developer makes to Claude after running a tool that Claude asked for. It must include the complete conversation history plus the new tool result block, which holds the tool's output. The history covers the user's question and the tool use block in which Claude requested the call. For a time lookup, the server sends the question "Whats the current time?", the tool use block and the tool result block, together with the tool schema.